**Q: On Claude Opus 4.5 we start the assistant's reply for it and request JSON with `output_format`. What changes for Claude Fable 5.2?**

Three steps apply when moving Messages API code from Claude Opus 4.5 or earlier. Replace assistant prefills, the reply openings you write yourself, with system prompt instructions. Parse tool input with a standard JSON parser. And replace `output_format` with `output_config.format`, whose SDK spellings are:

- Ruby: `output_config.format_`
- Java and PHP: `outputConfig.format`
- C# and Go: `OutputConfig.Format`

There is one exception. If your organization uses customer-managed encryption keys (CMEK), structured outputs aren't available for Claude Fable 5.2. In that case, send neither `output_format` nor `output_config.format`, and validate the JSON in your own code.